**Where do I look when the Claude API rejects a thinking block's signature?**

*Got a 400 about an invalid signature in a thinking block. I keep staring at the block itself and it looks fine. What should I be diffing?*

Look at what comes before the block. The Claude API runs a prefix check on thinking blocks you send back, and a failure returns a 400 `invalid_request_error` whose message starts like this:

```text
messages.{i}.content.{j}: Invalid `signature` in `thinking` block. The block is bound to a different conversation.
```

The leading position identifies the first block that failed. Take the request you sent when the model produced that block and compare three things with your current request: `system`, `tools`, and the messages that precede the block. Resending the same history fails the same way.